**Silent drops make me nervous. Is there an audit trail when the API strips another account's thinking?**

There is, in beta, on two platforms: the Claude API and Claude Models on Google Cloud (Google managed). Claude Fable 5.2 and Claude Mythos 5.2 thinking blocks work only in the account that produced them or in a linked account. When another account sends one, the API drops it and the request still succeeds.

Send the `thinking-binding-controls-2026-08-01` beta header, and the response lists every dropped block in `input_transformations`. Each of those entries has `reason: "organization_binding_mismatch"`. Log the entries with that reason to see which requests lost blocks because of the account binding.